**My understanding is that the vision-language enrichment in Unstructured Transform is optional and includes things like OCR and turning tables into HTML. Have I got that right?**

Yes on both counts. In the Unstructured Transform plugin from the Claude marketplace, enrichment is an optional part of the pipeline, applied to the structured elements (titles, paragraphs, tables, lists, images) that a document is partitioned into. The vision-language passes are these:

- image and table descriptions
- table-to-HTML conversion
- named-entity recognition
- generative OCR

The two you named are on that list, with the OCR pass described specifically as generative OCR. Descriptions of images and tables and named-entity recognition make up the rest.